**LiteLLM route `azure_ai/claude-opus-4-7` for Microsoft Foundry**

The `model` value `azure_ai/claude-opus-4-7` makes a LiteLLM gateway route requests from the Claude for Microsoft 365 add-ins to Microsoft Foundry on Azure (formerly Azure AI Foundry). `api_base` gives the resource address, ending in `/anthropic`. The environment variable `AZURE_API_KEY` is read twice, once for `api_key` and once for an `x-api-key` header under `extra_headers`.

```yaml
model_list:
  - model_name: claude-opus-4-7
    litellm_params:
      model: azure_ai/claude-opus-4-7
      api_base: https://your-resource.services.ai.azure.com/anthropic
      api_key: os.environ/AZURE_API_KEY
      extra_headers:
        x-api-key: os.environ/AZURE_API_KEY

litellm_settings:
  drop_params: true

general_settings:
  master_key: os.environ/LITELLM_MASTER_KEY
```

LiteLLM comes from a third party, and Anthropic does not endorse, maintain or audit it.